**GET `/v1/messages/batches/{message_batch_id}`: Retrieve a Message Batch**

Retrieve a Message Batch is an endpoint listed in the beta part of the Claude API reference. It is called with the HTTP method GET on the path `/v1/messages/batches/{message_batch_id}`, where the placeholder is replaced by the ID of one batch from the Message Batches API. A successful call returns a `BetaMessageBatch` object, which describes that batch.

```
GET /v1/messages/batches/{message_batch_id}
```